Fast mode on the Claude API is requested from C# with a single property on the message request. The call goes through the regular, non-beta path, `client.Messages.Create`. For a model such as `claude-opus-5-5`, build the usual `MessageCreateParams` with a model, a token limit and messages, then add the line `Speed = Speed.Fast`.

```csharp
var fastParams = new MessageCreateParams {
    Model = "claude-opus-5-5",
    MaxTokens = 4096,
    Messages = [new UserMessageParam { Content = "Hello" }],
    Speed = Speed.Fast,
};
var response = await client.Messages.Create(fastParams);
```